One AWS account or one Google Cloud project per group, with the IDs sent to the Anthropic account team, is how some cloud users keep zero data retention (ZDR) traffic for Covered Models apart from their other Claude traffic under Legacy ZDR. The groups are ZDR-eligible customers, every other customer, and the company's own usage. Eligible traffic moves only after the account team confirms ZDR is on. This method is for Amazon Bedrock and for Claude Models on Google Cloud (Google managed).